**Fetched pages full of boilerplate, plus oversized images. Which Claude API features deal with those two?**

Each has its own input-trimming lever. For pages, the web fetch tool offers dynamic filtering, which keeps boilerplate out of what gets fetched, so those tokens stay out of Claude's context. For vision inputs, image resizing brings pictures to an appropriate size.

Both target tokens that have no influence on the answer, and trimming such tokens rarely costs output quality. Savings are not automatic, though. Trimming levers interact with the prompt cache and with one another, so compare the total cost of a run before and after each change, and check with cache diagnostics that your cached prefix is still intact.